`betas` is an optional argument of the `anthropic_beta_workspaces` data source in the Anthropic Terraform provider. It is a list of strings, and its values are sent in the `anthropic-beta` header. They do not replace the provider's own `betas`; they are sent in addition to them. One value that matters for this data source is `efs-2026-10-01`, without which Terraform does not read the `inference_data_privacy` attribute.

```hcl
betas = ["efs-2026-10-01"]
```